The tabular-review skill, from the corporate-legal plugin in Anthropic's claude-for-legal repository, sets a sharing rule for its Google Sheets output. Under the plugin's practice profile, the review grid is attorney work product. Claude is therefore told to create the spreadsheet with restricted sharing, meaning owner only, and to tell the user to share it deliberately. The skill rules out defaulting to "anyone with the link."